Owners of Cafe24 (카페24) online shopping malls who want better sales and a higher conversion rate can find a Korean-language plugin for that purpose in the Claude marketplace. According to its listing, it bundles 10 skills aimed at those two goals. The maker is Automations.app, the entry is marked "Anthropic verified," and the plugin appears under the title "카페24 매출·전환율 개선 스킬 - Automations.app."